A custom tool like `search_knowledge_base`, which the developer defines and runs, can complete what a pre-fetched `search_result` block leaves open in the Claude Messages API. In one example, the user asks what Acme Dashboard does and which plans it is available on, and the message includes a "Product Overview" result that covers the first half only. `claude-opus-5-6` calls the tool with the query "Acme Dashboard pricing plans", the tool returns a "Pricing Plans" result, and the final answer cites the overview for the description and the pricing result for the plans.